A researcher types a phrase into SharePoint's search box and her report appears. She asks Claude for the same report and it finds nothing, with no error message to hint at a fault.

One possible cause lies in how the Microsoft 365 connector for Claude searches. Every query it runs against SharePoint and OneDrive files has isDocument=true added to it. That filter returns only files that the tenant's search index marks as documents. If the index has not marked a file that way, Claude misses it and no error is shown.

This explanation applies only when SharePoint's own search finds the file and Claude doesn't. An administrator can test it by running the same search in Graph Explorer with and without the filter. A Word, Excel, PowerPoint or PDF file found only without it calls for a Microsoft Support case.